**We still run some older Opus and Sonnet versions next to the new ones. Is a no-thinking mode limited to the latest models?**

It covers several generations. These models support turning off thinking on the Messages API:

- Opus: `claude-opus-5`, `claude-opus-4-8`, `claude-opus-4-7`, `claude-opus-4-6`, `claude-opus-4-5-20251101`
- Sonnet: `claude-sonnet-5-5`, `claude-sonnet-5`, `claude-sonnet-4-6`
- Haiku: `claude-haiku-5-5`, `claude-haiku-4-5-20251001`

Newer doesn't guarantee support: Claude Sonnet 5.6 always thinks. The `thinking.type` value also varies. Claude Sonnet 5.5 takes `"between_tools"`, while Claude Haiku 5.5 and Claude Opus 5 take `"disabled"`, all three at `high` effort or lower. The Models API reports what a model accepts in `capabilities.thinking.types`.